item describes itself in the Claude marketplace as a way to "Turn scattered CRM data into usable context for research, planning, follow-ups, and customer-facing work." CRM is short for customer relationship management. The claim is the listing's own, and it names four uses for the context that item makes available to Claude: research, planning, follow-ups, and work that faces customers.